Technical capability was not the only thing that set one AI tool apart for employees at Canva, the design and collaboration platform. An approachable interface and a particular communication style also counted as key differentiators, Anthropic's customer story says. Canva's Samantha Garrett, head of its internal AI Solutions team, said the tool "has this vibe in the way it responds" and that how it communicates "leaves you feeling warm afterwards," though people can't pinpoint why. The tool she was describing was Claude.